**We never submitted our Claude plugin to the directory. We just hand it out to our own teams. I assumed the developer portal would still have stats for it, but is that right?**

No. The developer portal holds usage figures for listings in Anthropic's directory. When you distribute a Claude plugin yourself, or only inside your organization, the figures are in Claude Code (Anthropic's command-line coding tool) or on the plugin's page in claude.ai. For a rollout to your organization's Claude Code users, you can measure the plugin's context cost and whether it's used. For use inside your organization on claude.ai, the plugin's page shows adoption and activity figures.